Claude Managed Agents, the pre-built harness for running Claude as an autonomous agent, is offered on four platforms: the Claude API, Amazon Bedrock, Claude Platform on AWS, and Claude Models on Google Cloud (Anthropic managed). It has beta status on all four. The three platforms other than the Claude API do not match it exactly, since some features and some session behavior differ there.